**Q: I'm new to the Feature Development Plugin and curious about the part where code gets written. What is Claude supposed to do once I approve?**

That part is Phase 5, Implementation, of the `/feature-dev` workflow, and its goal is to build the feature. After your approval, the workflow directs Claude to read all the relevant files that earlier phases identified. Claude then implements the feature using the architecture chosen in Phase 4 (Architecture Design) and the patterns discovered in Phase 2 (Codebase Exploration). Anthropic's plugin also calls for following the codebase's conventions strictly and writing clean, well-documented code. Progress is tracked continuously, with Claude updating its todos as the work advances.